# Worked example: choosing write scopes for a Zoom Events setup tool

Suppose a developer is building a tool that fills in the content of a conference on Zoom Events. Each job can be matched to a Zoom classic OAuth scope, meaning a named permission, using the scope list that ships with the partner-built Zoom plugin for Claude in Anthropic's knowledge-work-plugins repository.

**The agenda.** The tool creates sessions, revises them and removes canceled ones. `zoom_events_sessions:write` and `zoom_events_sessions:write:admin` cover those three operations. The same scopes also cover adding or deleting session reservations, creating or updating polls, creating or updating interpreters, and updating the session livestream configuration.

**The presenters.** Create a speaker, Update a speaker and Delete a speaker belong to `zoom_events_speakers:write` and `zoom_events_speakers:write:admin`. If the tool also shows existing speakers, List speakers and Get a speaker appear under `zoom_events_speakers:read` and `zoom_events_speakers:read:admin`.

**The exhibitors.** Adding, editing and removing them maps to `zoom_events_exhibitors:write` or `zoom_events_exhibitors:write:admin`, which list Create an exhibitor, Update exhibitor for an event and Delete an exhibitor.

**The tickets.** `zoom_events_ticket_types:write` handles creating, updating and deleting a ticket type. It also handles updates to registration questions, whether they belong to the event or to one ticket type.

**The uploads.** Sending files calls for `zoom_events_file:write`, or for its account-level counterpart `zoom_events_file:write:admin`. Either one lists Upload events file, Upload events multipart files, and Initiate and complete the multipart file upload.

With the plain forms, the tool's write scopes are:

```
zoom_events_sessions:write
zoom_events_speakers:write
zoom_events_exhibitors:write
zoom_events_ticket_types:write
zoom_events_file:write
```